**Q: Got `[Unauthorized Access]` from Claude Code auto mode. How do I see what it actually stopped?**

There are two places to look. You can read the blocked tool call in the conversation, or run `/permissions` in your terminal session and look under **Recently blocked**. The label won't tell you on its own, since `[Unauthorized Access]` is just the broad policy category that auto mode's server-side classifier gave as its reason.

In the conversation, press `Ctrl+O` to open the transcript viewer if the call appears shortened or folded into a summary line. On the **Recently blocked** tab, highlight the row and read the command or input shown below the list. Judge by that command or input and not by the row's description, which Claude or the tool wrote.